Taking a two-line description and already knowing what the user means about the other details is one quality, a more subjective one by his own account, that Scott Wu values in a model. He also named sustained follow-through on long-running tasks and good judgment with tools: the pull request, commit history, files of the codebase, clarifying questions, and whether a tool is needed at all. Wu, CEO of Cognition, listed these three strengths, without singling out a version, to explain why the company, which uses multiple models, sends Devin's autonomous, long-horizon work to Claude.